**How do I quote an item with `!` in a Claude Approvals policy? Single or double quotes?**

That depends on where the item sits in `.claude/approvals.yml`. Outside a condition, each `!` item takes double quotes. Inside a condition, it takes single quotes. Conditions, such as the value of an `if` key, are themselves always written in double quotes, so the single-quoted item ends up nested within the double-quoted condition.

Leaving the quotes off isn't a harmless slip: Claude Approvals refuses a policy file that has an unquoted `!` item. When a file with these items is refused, check each one for its quotes.